**I've been treating the Zoho Projects connector in the Claude marketplace as a reporting tool. It's read-only and can't change anything in our projects, right?**

No, it can make changes too, provided that it has the required permissions. The Claude marketplace listing for the Zoho Projects MCP connector says: "With the required permissions, it can also create, update, assign, and manage projects, tasks, milestones, and time entries." So an assistant using the connector could add a task, assign it or update a milestone, as long as those permissions are in place. The reporting side that you have been using is also real: the connector retrieves project data, tracks progress, identifies tasks and milestones, and accesses time-tracking information.